To bring Inbox placement, Deliverability, and Competitor Intelligence & Inspiration data into Claude, the Claude marketplace offers a plugin named Validity Engage, after the service it connects to. Two limits apply. Access is read-only, so retrieval is all the plugin does with that data. Pre-send QA is also outside its scope for now: the marketplace listing states that the plugin "does not currently support Pre-send QA."